For zero data retention, Anthropic added a dedicated value to one of the Workspace settings, and the `ant` command-line tool picked it up on 2026-12-18 in version 2.22.0. The value is written `none`, and the Workspace setting that takes it is `safeguards_storage`.